**Decision guide: naming state in a sessionless MCP server**

Under SEP-2567 (Final, created 2026-03-11), the Model Context Protocol (MCP) has no sessions, so cross-call state is expressed with a handle: an ID returned by a creation tool and passed to later tools. How you apply the pattern depends on the kind of object.

**If the object is a durable resource,** follow the widely deployed remote servers where this is already the norm. SEP-2567 cites four official ones:

| Server | Create tool and returned ID | Tools that take the ID |
| - | - | - |
| Linear | `create_issue`, issue id | `get_issue`, `update_issue`, `create_comment` |
| Notion | `notion-create-pages`, page id | `notion-update-page`, `notion-move-pages` |
| GitHub | `create_pull_request`, PR number | `pull_request_read`, `update_pull_request`, `merge_pull_request` |
| Stripe | `create_customer`, customer id | `create_invoice`, `list_subscriptions` |

**If the object is less persistent,** such as a browser context or an in-progress cart, use the same create-then-operate shape with limits. You can give the object a limited lifetime, restrict its discoverability to the principal that created it, or combine the two.

**If the work has to travel,** an explicit ID is what makes that possible. Session state could not be addressed from outside the session that created it, so a cart from one chat was invisible in another. A `basket_id` can be passed into a new conversation to resume work, handed to a different agent, or shared with a colleague.

In all three cases the division of duties is the same. The server owns the state, the client holds a name for it, and the server checks authorization on every call.